Whenever Owen spins his mouse wheel quickly to look back through a long Claude Code session, the view speeds up and overshoots the test output he was hunting for. He has taken to scrolling one careful click at a time.

Owen uses fullscreen rendering, Claude Code's flicker-free alt-screen renderer, where mouse-wheel scroll speed is accelerated during fast scrolls. The Boolean setting `wheelScrollAccelerationEnabled` controls that, and its default is `true`. Setting it to `false` makes Claude Code scroll at a constant rate per wheel notch, including during fast scrolls:

```json
{
  "wheelScrollAccelerationEnabled": false
}
```

Any settings file accepts the key: user, project, local or managed. Because this is a personal preference, Owen puts it in his user file, `~/.claude/settings.json`.